Lena manages laptops for a software agency of thirty people. The engineering lead has asked that every developer be able to have Claude run a dependency check on their own machine each week without starting it by hand. Some laptops have not had their apps updated in a long time, and Lena needs to know which installs are ready.

The feature involved is local scheduled tasks in Claude Code Desktop, which start a new Claude session automatically on the user's machine at a chosen time and frequency. Local scheduled tasks require Claude Desktop 1.1.5368 or later.

Lena compares each laptop's Claude Desktop version with 1.1.5368 and updates any that fall below it. She also tells the developers that these tasks fire only while the app is open and the computer is awake.